Pulling the newly generated text out of a streamed Claude response takes one check per event. In the Claude API Rust SDK, an event either yields a fragment of text or yields nothing, which is why the accessor returns an optional value. That accessor is `event.text_delta()`. In the fragment below, `event` is one event read from the stream with `try_next()`, and `text` is bound only when a fragment is present.

```rust
if let Some(text) = event.text_delta() {
    print!("{text}");
}
```